Returning 503 to a duplicate webhook looks odd, but the Linear × Claude Managed Agents bridge quickstart does it on purpose when the original attempt has not finished. A 204 would tell Anthropic the event was delivered before anyone knows whether handling succeeded. The same reasoning delays recording an event as handled until the work completes, so that a retry following an error is processed and the reply survives. Duplicates are recognizable because Anthropic resends a failed delivery with an unchanged top-level `event.id`.